**Opus, Sonnet, Haiku, or Fable?**

A developer deciding between Claude Fable 5.2, Claude Opus 5.6, Claude Sonnet 5.6, and Claude Haiku 5.5 has three questions to answer. Is the model capable enough for the work, is it fast enough, and is its price acceptable? Prices range from $8 / $40 per million input / output tokens for Claude Fable 5.2 down to a starting $0.10 / $0.50 for Claude Haiku 5.5, and comparative latency ranges from moderate to fastest. Capabilities, speed, and cost are the factors covered in the Claude Platform guide called "Choosing the right model".